Adopting Claude Fable 5.2 raises two separate questions. One is what changes when leaving the current model, and the other is how `claude-fable-5-2` behaves differently and how to prompt it. Anthropic answers each with its own guide. A developer coming from Claude Fable 5.1 or a Claude Opus model reads the Claude Fable 5.2 migration guide for the first question. For model-specific behavior and prompting patterns, the guide is Prompting Claude Fable 5.2.